Kauneonga is a plugin listed in the Claude marketplace on claude.com. Its maker is Kauneonga LLC, and the listing carries the "Anthropic verified" label. The plugin's stated job is to let people work with their answering service from Claude. An answering service takes messages on a client's behalf, and Kauneonga brings that service into Claude for clients who have their own client portal login.